A rubric edit made partway through an eval hill-climb on a Claude-powered app is not complete when the new wording is saved. Everything is re-graded under the changed rubric. The shift between old and new grades is quantified. Finally, a decision is made with the user about whether the rounds already run still stand. Such edits typically follow mid-run grader drift, where one failure bucket resists three rounds of correct-looking content and its rubric turns out to need changing.